**Q: Planning to force broker sign-in for Microsoft 365 fleet-wide tomorrow. Anything to watch for?**

Update all devices first. In Claude Desktop on 3P (third-party deployments), you force it with this setting:

```json
{"microsoftAuthBroker": "required"}
```

With `required`, Microsoft 365 sign-in fails without the OS identity broker, and the refresh token stays held by the broker. The broker is Web Account Manager on Windows and the Company Portal SSO extension on macOS. An older version of the app treats `required` as `disabled`, which means browser only, so a device that has not been updated signs in through the browser. Linux has no broker, and `required` is not supported there.